**Our IT help channel is flooded with repeat asks. Can Claude Tag sort them without Jira connected?**

Yes. Triaging requests is a Claude Tag use case built for support, ops, IT or any other intake channel in Slack, and it needs no connection (an admin-linked tool) to work. Claude answers the requests that it can, flags duplicates, routes the rest, and rolls up the themes that it sees across them. An issue tracker such as Jira, Linear or Asana is optional and matters for filing requests as tickets. You can also set Claude Tag to watch the channel, so that nobody has to mention `@Claude` on each new request.